Priya builds a Claude Code plugin that drafts customer replies, and she asks each user for a writing voice. People type "friendly", "Formal!" or leave typos, and her skill can't make sense of half the answers. She wants a short menu instead of a free-text box.

In the plugin manifest, `.claude-plugin/plugin.json`, the `userConfig` key declares values that Claude Code prompts for when the plugin is enabled. Adding `options` to one of those fields makes users choose from a fixed list:

```json
{
  "userConfig": {
    "tone": {
      "type": "string",
      "title": "Tone",
      "description": "Voice for generated replies",
      "options": ["neutral", "warm", "formal"],
      "default": "neutral"
    }
  }
}
```

There is one cost to check before shipping. As soon as any field declares `options`, anyone running a Claude Code version before v2.1.271 can't load the plugin at all.